**Q: Can I skip both the Console and programmatic access, and build a Claude Platform MCP tunnel entirely from my shell?**

No. Once you skip programmatic access you are in manual provisioning, and that always begins with a tunnel created in the Claude Console. Automatic tunnel creation belongs to the setup component, which only the programmatic access path uses.

The manual work comes in three parts:

1. Get the tunnel token from the Console.
2. Generate a CA (certificate authority) and a server certificate on your own. This flow requires `openssl` 1.1.1 or later on the host.
3. Register that CA in the Console.

Only the second part is purely local, since the token and the CA registration both go through the Console. MCP tunnels on Claude Platform are a research preview feature.